Dana sells warehouse shelving and has just finished a call with a prospect. She wants to update the deal, add a note and set herself a task in HubSpot while she is still working in Claude. She also does not want her records changed without confirmation.

The `crm-manage` skill in the Windsor.ai for CRM & Pipeline plugin for Claude makes confirmed changes to CRM (customer relationship management) records through Windsor.ai. Its actions include creating and updating HubSpot contacts and deals, creating companies, tasks and notes, and upserting contacts, which means updating a contact that exists or creating one that does not. The skill covers four systems: HubSpot, Salesforce, Pipedrive and GoHighLevel. That list is shorter than the one for the plugin's reporting skill, `crm-insights`, which also covers Zoho CRM and ActiveCampaign.